A developer is automating onboarding so that new hires get the right Zoom role on their first day. She finds two permissions that look identical and cannot tell which to pick.

The two are `role:write:admin` and `role:master`, both classic Zoom OAuth scopes (named permissions an app requests). In the classic scopes reference of the Zoom plugin in anthropics/knowledge-work-plugins, they list the same eight APIs:

- Create a role
- Update role information
- Delete a role
- Assign a role
- Unassign a role
- List roles
- List members in a role
- Get role information

Their descriptions separate them. `role:master` reads "View and manage sub account user roles", while `role:write:admin` reads "View and manage all user roles". If her new hires' roles sit in sub accounts, `role:master` is the match; `role:write:admin` is the one described as applying to all user roles.